**I added Claude Code's folder to PATH in my PowerShell profile, so the VS Code extension should see it. Why do I still get `Could not locate the Claude CLI on PATH`?**

The Claude Code VS Code extension doesn't run your PowerShell profile, so a PATH edit that lives only there never reaches it. On Windows, set the PATH entry for the `claude` install directory as a user or system environment variable instead.

Restart VS Code afterward. The extension checks the PATH that VS Code captured at startup, which means a PATH change takes effect only after a restart. Until it finds the installed `claude` executable there, the extension refuses to launch Claude Code in a PowerShell integrated terminal.